An escape-room designer's Go tool builds puzzle prompts for the Claude API in the afternoon and sends them overnight. She wants a test proving that what she saves is what comes back.

With the Anthropic Go SDK, she marshals the `MessageNewParams` request, rebuilds it with `UnmarshalJSON`, and attaches the stored bytes with `param.SetJSON`, which requires SDK v1.20.0 or later:

```go
original := anthropic.MessageNewParams{
	Model:     anthropic.ModelClaudeOpus5_6,
	MaxTokens: 1024,
	Messages: []anthropic.MessageParam{
		anthropic.NewUserMessage(anthropic.NewTextBlock("Write a riddle about a key")),
	},
}
b, err := json.Marshal(original)
if err != nil {
	panic(err)
}

var params anthropic.MessageNewParams
if err := params.UnmarshalJSON(b); err != nil {
	panic(err)
}
param.SetJSON(b, &params)

b2, _ := json.Marshal(params)
fmt.Println(string(b) == string(b2)) // true
```

The comparison holds because `params` now marshals to the stored JSON and not to its fields. For the same reason, editing a body field afterward doesn't change what is sent. Without `param.SetJSON`, a round trip through a parameter struct can drop values with no error.